Code that manages tunnels through the Claude platform's Admin API path `/v1/organizations/tunnels` is calling endpoints that have been superseded. Anthropic keeps them available during a migration window. Their replacement is the Tunnels API, whose paths begin with `/v1/tunnels`. An integration moving over has to send the header `anthropic-beta: mcp-tunnels-2026-06-22`, and its maintainers should know that the replacement is a research preview that can change with no deprecation period.